**I'd rather see it than take anyone's word for it. What should the sign-in redirects for the Claude Office add-in look like on the wire?**

Run a network capture on a test machine and read the query strings of the redirects to `pivot.claude.ai`.

A redirect to `pivot.claude.ai/auth/callback` carries one of two pairs. You'll see `code` and `state` for Google sign-in with Vertex AI, where `code` is a one-time authorization code and `state` is a random value the add-in generated beforehand. You'll see `admin_consent` and `tenant` for Microsoft admin consent. Authorizing an MCP connector redirects to a different path, `pivot.claude.ai/auth/gateway-callback`, with `code` and `state`.

The thing to confirm is an absence: no `access_token` parameter shows up in these redirects.